A retail group has several Claude Enterprise organizations readable by one Compliance Access Key. Its reporting tool lets an analyst pick some projects and a person, then fetches the matching cloud sessions. Many of those searches fail with a 400.

The project filter on the Compliance API's remote session list, `project_ids[]` on `GET /v1/compliance/apps/sessions/remote`, applies to projects in the new projects experience and has strict rules:

* The request must cover exactly one organization. If the key can read several, pass the project's `organization_uuid` as the only `organization_ids[]` value.
* `project_ids[]` cannot be combined with `user_ids[]`.
* The projects together can hold up to 5,000 sessions.

Breaking any of these returns a 400. The tool should group the chosen projects by organization and send separate requests for each. It should disable the person picker when projects are selected, and send fewer projects per request when their combined sessions exceed 5,000.